**Why a Go weather tool wraps "20°C, Sunny" in a struct**

The string "20°C, Sunny" is wrapped before a Go tool hands it back to Claude. With the beta tool runner of the Claude Go SDK, which executes tools automatically, the function receives a `context.Context` plus a typed input struct and produces two values, a result and an `error`. The text goes into `anthropic.BetaTextBlockParam`, a pointer to that goes into `OfText`, and the outer result type is `anthropic.BetaToolResultBlockParamContentUnion`.

```go
type GetWeatherInput struct {
	Location string `json:"location" jsonschema:"required"`
}

handler := func(ctx context.Context, input GetWeatherInput) (anthropic.BetaToolResultBlockParamContentUnion, error) {
	return anthropic.BetaToolResultBlockParamContentUnion{
		OfText: &anthropic.BetaTextBlockParam{Text: "20°C, Sunny"},
	}, nil
}
```